**Declaring a trial missing after a web search**

If even one search result shows that a trial exists, its web-built record must not say `"found": false`, however many other fields remain empty. That value is reserved for the case where no result gives evidence of the trial at all. The instruction is addressed to Claude in reference/sources.md of the Clinical Trial Forecast skill (Anthropic's anthropics/life-sciences repository), and it covers runs where web search is permitted but a registry connector and web fetch are both absent.